**Scope of the diagnosis header under preserved thinking**

The diagnosis header is the Claude API's explanation of why `thinking` blocks failed the preserved-thinking check on models such as Claude Fable 5.2. Its scope is narrow. When a request carries several edits to the prefix (the `system` prompt, `tools` and earlier messages), only the earliest is reported: the header gives the cause of the first failing block, and the kind reads `multiple`. The remaining edits are not itemized. On cloud platforms, whether the header is forwarded on a 200 response is up to the platform.